A developer building a garden-layout app thinks of its launch tool as a plain button, so he left the description as "launcher". He assumes nobody reads it, because people will open the app with a click from the Artifacts page in Claude.

The tool is a global entry point, a mark that lets Claude list a remote connector's MCP App on that page. Marking a tool doesn't limit it to that page. Claude can also call the same tool in a conversation where the connector is turned on, so the `description` should be written for conversations too. He replaces the placeholder with a sentence that says what the tool does:

```json
{
  "name": "open_garden",
  "title": "Garden Layout",
  "description": "Open the garden layout editor to plan beds and paths."
}
```